`/reload-plugins` became unnecessary in two situations with Claude Code 2.1.337. When a plugin is installed by `claude plugin install` in another terminal, or by a SessionStart hook, a session that is already open can now load that plugin without the command being run. Claude Code is Anthropic's agentic coding tool, and the changelog lists this as an improvement.